**SDK automatic compaction and server-side sampling loops**

Automatic context compaction in the Anthropic Python SDK, configured with `compaction_control` on `tool_runner`, summarizes history once token usage passes a threshold. As of the Claude Cookbook guide of November 2025, it did not work optimally with server-side sampling loops, such as server-side web search tools. Cache tokens accumulate across those loops, so compaction can trigger prematurely on the basis of cached content rather than actual conversation history. The guide advised waiting for this limitation to be addressed before using compaction in such workflows.